Renata looks after the laptops at a logistics firm and has just pushed a policy file to every developer machine. One developer, whose work runs through Amazon Bedrock, asks whether he will now be forced through the company's new sign-in too.

The policy is part of Claude Code's managed settings, the configuration an administrator places on a machine. When those settings set `forceLoginMethod` to `"gateway"`, or set `forceLoginGatewayUrl`, Claude Code sessions on that machine need the Claude apps gateway sign-in, done by running `/login` and finishing on the **Cloud gateway** screen.

One exception applies: a session that selects a cloud provider through a variable such as `CLAUDE_CODE_USE_BEDROCK` doesn't need the gateway sign-in. Renata's Bedrock developer is covered as long as he selects the provider that way. Colleagues who don't select a cloud provider must sign in through the gateway.